# Worked example: reading cache fields in gateway responses for Claude Desktop on 3P

An administrator of Claude Desktop on 3P (third-party) inspects a response that the organization's LLM gateway returned for a turn in the Claude tab. The cache-related part of the provider's `usage` object looks like this, with illustrative numbers and other fields omitted:

```json
{
  "usage": {
    "cache_creation_input_tokens": 1200,
    "cache_read_input_tokens": 48000,
    "cache_creation": {
      "ephemeral_5m_input_tokens": 0,
      "ephemeral_1h_input_tokens": 1200
    }
  }
}
```

The gateway must return the provider's `usage` unchanged on every response. Each group of fields serves a different purpose.

`cache_creation_input_tokens` and `cache_read_input_tokens` feed the session's token count, which comes from the `usage` of the latest response. Suppose the gateway dropped both. The session would undercount the conversation, and requests would hit the provider's limit before the session compacts, that is, before it summarizes the long conversation.

The `cache_creation` object feeds telemetry. Suppose the gateway kept the two fields above but removed this object. The API request event in the OpenTelemetry export would then report `0` for both `cache_creation_5m_tokens` and `cache_creation_1h_tokens`.

The two lifetimes in the field names match the lifetimes that sessions can request. In the Claude tab, the main conversation's `cache_control` breakpoints ask for one hour, written as `"ttl": "1h"`. Scheduled tasks can differ in Claude Desktop 19.28495.1 or later: when a task's schedule starts the run, it can ask for five minutes for the conversation and keep the one-hour request for the tools and the system prompt.